`arm64-v8a` is the CPU architecture that most modern Android devices, those from 2017 and later, use, according to the SDK Size Optimization guide in the Zoom plugin for Claude. For that reason, the guide advises developers of apps built on the Zoom SDK to add the `armeabi-v7a` architecture only when they need to support older 32-bit devices. The choice is made in the Gradle `abiFilters` setting, where `abiFilters 'arm64-v8a'` covers modern devices only.